A recruiter needs a small change to the page that candidates see when they get an offer, but every engineer is busy with the product. Internal tools at her company tend to die this way.

Tennr faced the same pattern. It is a patient orchestration platform that helps providers get patients into the right care setting faster by automating intake, documentation, authorization, and scheduling work. In July 2026 it launched recruiting.tennr.com, an internal offer presentation portal built in Claude Code, and made Claude Tag (beta), Claude as a Slack teammate, its primary maintainer through a dedicated Slack channel. According to Anthropic's September 2026 article, recruiters, People team members, hiring managers, and RevOps @-mentioned Claude with plain-language requests. Claude shipped the code change, deployed it, and reported back, so engineers stayed on product work.